**Does setting the iMessage plugin's policy to `disabled` still let my own texts through?**

It does. In the iMessage channel plugin for Claude Code, the `disabled` DM policy (the rule for who can message the assistant directly) drops everything except self-chat. Self-chat is texting yourself from any device signed into your Apple ID, and it always bypasses the access gate.

In practice, a message from a friend or partner is dropped under `disabled`, while a message you send to yourself still reaches the assistant. The plugin's default policy is different: `allowlist` lets through the specific phone numbers and email addresses you have added.